On a monitoring chart at an insurance brokerage, the request ceiling for plugin calls appears to change between calls: marketplace checks report a far smaller one than list calls do. The on-call engineer suspects a parsing bug.

The numbers are correct. Responses from the Plugins API for Claude Enterprise organizations include `anthropic-ratelimit-requests-*` headers, and these describe the limit that applies to that request. On marketplace validation, they describe its limit of 10 requests per minute. On a `429`, they describe whichever limit refused the request. The chart should keep a separate series for each kind of call.

A request over a limit receives `429 Too Many Requests` together with a `retry-after` header, whose value is the number of seconds to wait. A client that receives the response below pauses for 12 seconds and then retries:

```http
HTTP/1.1 429 Too Many Requests
retry-after: 12
```